**The page type returned when listing sessions in Go**

Go code written around `pagination.PageCursor` matches the Anthropic Go SDK's beta list methods for agent versions, environments, environment work and session events. Listing the sessions themselves yields something else: GET /v1/sessions comes back as `*pagination.BidirectionalPageCursor[anthropic.BetaManagedAgentsSession]`, so a variable for that result needs the bidirectional type. The beta method that returns it is `client.Beta.Sessions.List`.

```go
// params is an anthropic.BetaSessionListParams
var page *pagination.BidirectionalPageCursor[anthropic.BetaManagedAgentsSession]
var err error
page, err = client.Beta.Sessions.List(ctx, params)
```